**A teammate says `between_tools` is the new replacement for `disabled` across the whole Claude lineup. True?**

Your teammate is mistaken. `"between_tools"` is a thinking type that only Claude Sonnet 5.5 accepts. Any other model answers with a 400 `invalid_request_error` from the Claude API:

```text
"thinking.type.between_tools" is not supported for this model.
```

To fix such a request, send a thinking type that the target model accepts. Claude Opus 5 and Claude Haiku 5.5, for instance, turn thinking off with `{"type": "disabled"}` at `high` effort or lower. Claude Sonnet 5.6 always thinks, so for that model you leave out `thinking` and lower effort.